**Making an agent check its work before continuing in an Agent Skill**

To stop an agent from moving forward with flawed output, a skill can tell it to test the result first. After completing the work, the agent runs some kind of check, such as a script, a checklist used as a reference, or its own self-check. Any problems found get fixed, and the check runs again, as many times as it takes to pass. Among Agent Skills patterns, this repeat-until-passing cycle is known as a validation loop.